The per-conversation summary from `drop_block_probe.py` has three parts. The script replays captured Claude API requests to see which thinking blocks fail the preserved-thinking check, which on models such as Claude Haiku 5.5 requires the earlier conversation to be unchanged. `first_break_turn` is the turn at which the conversation first broke. `distinct_dropped_blocks` counts the turns of reasoning that the conversation lost. The third part lists the patterns seen. This command runs a `drop_block` replay, one conversation per file, and sends billed requests:

```text
python3 shared/preserved-thinking-migration/drop_block_probe.py captures/ --yes --json probe.json
```